**`ant auth login --scope org:admin`**

The command `ant auth login --scope org:admin` is one of two sources for the OAuth access token that the Claude API's Federation Issuers endpoints require. Its `--scope` option names `org:admin`, the scope those endpoints need.

```
ant auth login --scope org:admin
```

The other source is a workload identity federation (WIF) rule. A token from either route can be used with the create, list, get, update and archive operations under `/v1/organizations/federation_issuers`, provided it has the `org:admin` scope. Admin API keys are not accepted in its place.